Each morning a food-truck locator builds today's list of pitches and menus in a PHP variable. Claude should be able to use it for the day, and tomorrow brings a new list.

The Claude Files API handles both needs in one call through the Anthropic PHP SDK. `FileParam::fromString()` uploads text held in memory, and `expiresInSeconds: 86400` makes the file expire one day after upload:

```php
use Anthropic\Core\FileParam;

$temporary = $client->files->upload(
    file: FileParam::fromString($content, 'report.txt', contentType: 'text/plain'),
    expiresInSeconds: 86400,
);
```

This uses `$client->files` with no beta header, which needs SDK 0.43.0 or later. Once the day has passed, any message that still references `$temporary->id` fails, so the app must switch to the newest upload's ID. The expiry can't be changed later and is not a guaranteed-deletion control.